# Worked Example: A Hook That Reads Its Settings Defensively

Suppose a Claude Code plugin has a bash hook that is configured by `.claude/my-plugin.local.md`. The steps below apply advice from the plugin-settings skill in the plugin-dev plugin (anthropics/claude-plugins-official). `STATE_FILE` holds the file's path, and `FRONTMATTER` holds its YAML frontmatter, the fields between the `---` markers.

**Step 1: handle a missing file.** The skill advises sensible defaults when the settings file doesn't exist, and reading from the file otherwise.

```bash
if [[ ! -f "$STATE_FILE" ]]; then
  # Use defaults
  ENABLED=true
  MODE=standard
else
  # Read from file
  FRONTMATTER=$(sed -n '/^---$/,/^---$/{ /^---$/d; p; }' "$STATE_FILE")
fi
```

The remaining steps concern a file that exists.

**Step 2: validate a number.** The skill's check accepts `max_value` only as digits from 1 to 100. A value of `250` or `abc` prints a warning to stderr, and the hook carries on with the default of 10.

```bash
MAX=$(echo "$FRONTMATTER" | grep '^max_value:' | sed 's/max_value: *//')

if ! [[ "$MAX" =~ ^[0-9]+$ ]] || [[ $MAX -lt 1 ]] || [[ $MAX -gt 100 ]]; then
  echo "⚠️  Invalid max_value in settings (must be 1-100)" >&2
  MAX=10  # Use default
fi
```

**Step 3: check any path.** If the settings contain file paths, the skill says to test them for path traversal. A `data_file` value containing `..` gets a warning on stderr and ends the script with `exit 2`.

```bash
FILE_PATH=$(echo "$FRONTMATTER" | grep '^data_file:' | sed 's/data_file: *//')

if [[ "$FILE_PATH" == *".."* ]]; then
  echo "⚠️  Invalid path in settings (path traversal)" >&2
  exit 2
fi
```

**Step 4: branch on configuration.** In the skill's "Configuration-Driven Behavior" pattern, hooks or commands read a field such as `validation_level` and select `strict`, `standard` or `lenient` validation. A file with `validation_level: strict` takes the first branch.

```bash
LEVEL=$(echo "$FRONTMATTER" | grep '^validation_level:' | sed 's/validation_level: *//')

case "$LEVEL" in
  strict)
    # Apply strict validation
    ;;
  standard)
    # Apply standard validation
    ;;
  lenient)
    # Apply lenient validation
    ;;
esac
```